**Q: I assumed that when a customer's DPA demands very fast breach notice, the dpa-review skill just swaps in our playbook number. Is that all it does?**

No, there is a research step too. The dpa-review skill in Anthropic's claude-for-legal privacy-legal plugin warns that an aggressive breach notification window in a customer's Data Processing Agreement often requires notice before the processor knows what happened. To respond, Claude is told to research the regulatory floor for each regime that applies, cite primary sources for it, and then compare that floor with the team's playbook position. The playbook supplies the team's negotiating position, while the legal minimum comes from primary law, so the reviewing attorney can see the two side by side.